Comparing logs from a long product-sourcing session, a developer notices that a continued request shows the same context changes as the one before it. She suspects that her settings were ignored.

Her agent combines context editing with Resumable Messages, a Claude API beta (header `resumption-2026-10-08`) in which a paused turn returns a token that continues it. A request carrying a token of type `available` repeats the edits made earlier. It makes new edits only after a result from a server tool, meaning a tool whose calls the API runs.

What she saw is therefore normal. If the resumed turn simply keeps writing its supplier comparison, no fresh edits occur. If it reaches a server tool result, new edits can follow from that point. Her log check should expect repeated edits on a resuming request and not flag them.